**`delta` types in `content_block_delta`**

The `delta` field of a `content_block_delta` event in a Claude Messages API stream is a `RawContentBlockDelta`, which has five possible types. Each type puts its payload in a different field:

- `text_delta`: `text`
- `input_json_delta`: `partial_json`, a string
- `citations_delta`: `citation`
- `thinking_delta`: `thinking`
- `signature_delta`: `signature`

A text delta event has this shape:

```json
{"type": "content_block_delta", "index": 0, "delta": {"type": "text_delta", "text": "Hello"}}
```